More than 100 image formats is the range claimed in the Claude marketplace listing for a plugin that handles images on a Windows PC from an AI agent. Beyond converting images in batches, the listing names resizing, effects and metadata, along with PDF albums and slideshows. The plugin described with this figure and this feature list is Contenta Converter.